**What Claude can see in VS Code with telemetry off or on Bedrock, Vertex and Foundry**

With telemetry turned off, Claude Code in VS Code gained two abilities on December 18, 2026, in version 2.1.353: Claude could list open tabs and read recent terminal commands. For users on Bedrock, Vertex or Foundry, the release extended just one of that pair. That one was Claude's tool for listing open tabs.